A backend developer's agent has just had a network request blocked, and she wants to know how it should phrase a request for access so that she can approve or reject it. NVIDIA OpenShell's policy advisor guide, `policy_advisor.md`, shows the format. The self-hosted sandboxes example in anthropics/claude-quickstarts carries an unmodified copy from OpenShell v0.1.2.

A policy proposal is JSON with an `intent_summary` string and an `operations` array of `addRule` entries. Each `addRule` has a `ruleName` and a `rule` holding `name`, `endpoints` and `binaries`, with each binary given by `path`. The agent submits it with `POST /v1/proposals` at `http://policy.local`.

```json
{
  "intent_summary": "Allow gh to update repository contents in NVIDIA/OpenShell only.",
  "operations": [
    {
      "addRule": {
        "ruleName": "github_api_repo_contents_write",
        "rule": {
          "name": "github_api_repo_contents_write",
          "endpoints": [
            {
              "host": "api.github.com",
              "port": 443,
              "protocol": "rest",
              "enforcement": "enforce",
              "rules": [
                {
                  "allow": {
                    "method": "PUT",
                    "path": "/repos/NVIDIA/OpenShell/contents/**"
                  }
                }
              ]
            }
          ],
          "binaries": [
            {
              "path": "/usr/bin/gh"
            }
          ]
        }
      }
    }
  ]
}
```